`tool_configuration.enabled` is a deprecated boolean from the `mcp-client-2025-04-04` version of Claude's MCP connector, the beta Messages API feature for remote Model Context Protocol (MCP) servers. It lived inside an `mcp_servers` entry. Its replacement is `default_config.enabled` on an MCPToolset, the configuration object in the `tools` array. A value of `false` carries over directly.

Deprecated, inside the server entry:

```json
{"tool_configuration": {"enabled": false}}
```

Current, inside `tools`:

```json
{
  "type": "mcp_toolset",
  "mcp_server_name": "example-mcp",
  "default_config": {"enabled": false}
}
```